**Routing computer use and browser use calls from Claude**

An application that offers Claude the computer use or browser use toolset receives calls to individual member tools, such as `navigate` or `screenshot`. Dispatching one of these Claude API calls takes two pieces of information from its `tool_use` block. The member tool is given in `name`, and the toolset it belongs to, either `"browser"` or `"computer"`, is given in a second field called `toolset_name`. The dispatcher should key on both.